A software developer who has only just started with Claude and an engineer who is already an experienced builder both fall within the intended audience of the same Anthropic event series, as do technical leaders building with AI. According to Anthropic, there are sessions suited to each level. The series aimed at this audience is called Code with Claude.